An error tool result is what a self-hosted sandbox worker in Claude Managed Agents (beta) posts when the MCP server it wraps reports a tool error. In this setup the server's tools are declared as custom tools, the worker forwards each call to the server, and responses return as `user.custom_tool_result` events. Because the failure is delivered as a result, it is available for the agent's model to react to.